**Why doesn't my connection failure match `*anthropic.Error` in Go?**

*I thought every error from the Anthropic Go SDK was an `*anthropic.Error`. With my network down, `errors.As` returns false for it. Bug?*

That is expected behavior. The Anthropic Go SDK returns `*anthropic.Error` when the Claude API responds with a non-success status, and failures that don't originate from the API have other types. When the SDK can't connect, search the error for a `*url.Error`. That error might in turn wrap a `*net.OpError`, so treat the inner one as optional.

```go
var urlErr *url.Error
if errors.As(err, &urlErr) {
	println("URL error:", urlErr.Error())

	var opErr *net.OpError
	if errors.As(err, &opErr) {
		println("network error:", opErr.Error())
	}
}
```

In this snippet, `err` is the error that a call such as `client.Messages.New()` returned.